A security reviewer at a software consultancy is asked at which moments an Ory add-on steps into a Claude Code session. The Ory Agent Plugin, Ory's plugin for Claude Code, answers through its hooks, which are pieces of the plugin that run at specific events. Its marketplace listing names six. `PermissionRequest` runs when Claude asks for permission. `PreToolUse` runs before a tool call, `PostToolUse` runs after a tool call, and `PostToolUseFailure` runs after a tool call fails. `SessionStart` runs when a session starts and `SessionEnd` runs when a session ends. The reviewer can report that the plugin has a hook at both ends of a session, on both sides of a tool call, on failed calls, and on permission prompts. The listing describes the plugin as providing authentication, authorization and audit for every tool call.